Sellers on a secondhand furniture marketplace see only "Listing rejected" when moderation stops their post, so they resubmit the same text or write to support. For Claude-based moderation in production, the recommended practice is clear feedback: when input is blocked or a response is flagged, users should get informative, constructive help with why it was flagged and how to rephrase it.

The `explanation` field serves this purpose. The moderation prompt sent through the Claude API asks for a JSON object with `violation`, `categories` and `explanation`, and says to include the explanation only if there is a violation. The marketplace's Python code parses the reply into `assessment` and surfaces that field:

```python
contains_violation = assessment["violation"]
explanation = assessment.get("explanation") if contains_violation else None

if contains_violation:
    print(f"Explanation: {explanation}")
```

The developer shows this text in the rejection notice in place of the bare two-word message.